**`mock.clock` and `mock.env`**

`mock.clock` and `mock.env` are ready-made mocks exported by the `claude-code/testing` kit for Claude Code mods. Both take the test function's `on` argument. `mock.clock(on)` answers the mod's `$.clock` and returns a mock clock that the test itself moves forward, which means a timer can be tested without waiting. `mock.env` answers `$.env.get` using the variables you pass in:

```typescript
mock.env(on, { CI: 'true' })
```